# Troubleshooting: cache diagnostics returned a reason but named no divergence

**Applies to:** cache diagnostics on the Claude API and Claude Models on Google Cloud (Anthropic managed), where a request passes an earlier response's `id` as `diagnostics.previous_message_id` to learn why the prompt cache missed.

**Symptom:** `cache_miss_reason.type` is `previous_message_not_found` or `unavailable`. Of the six possible types, these two say that no comparison was produced. The other four (`model_changed`, `system_changed`, `tools_changed`, `messages_changed`) locate the first divergence.

## `previous_message_not_found`

The API compares fingerprints, which are stored sets of hashes and token-count estimates keyed by response `id`. This type says that none is stored for the ID you supplied. It does not show that your request changed. Check the usual causes:

- The earlier request was sent without the `diagnostics` object.
- The earlier request ran in another workspace.
- Too much time has gone by since the earlier request.

Send `diagnostics` with every turn, and keep consecutive turns close together in time.

## `unavailable`

Your request was processed normally, but there was no diagnostic information for it. One case is that `model`, `system` and `tools` match while some other prompt-affecting setting differs:

- `tool_choice`
- `thinking`
- `context_management`
- `output_config`
- `output_format`
- the set of active `anthropic-beta` headers

Another case is a very long conversation in which the divergence lies past the comparison horizon, deeper than the comparison reaches.

Compare those six settings across the two requests and hold them constant for as long as the cached conversation lasts. When `unavailable` keeps appearing, work through the manual troubleshooting checks for prompt caching.